**Q: First time removing an Enterprise Frontier Safeguards customer completely, linked workspace and all. Could someone give me a checklist?**

Deleting an Enterprise Frontier Safeguards (EFS) customer's user profile with a linked workspace on Claude Platform takes five steps:

1. Stop every request carrying the user profile ID, have the customer respond to open Safety Cases, and wait until they close.
2. Download the files and results you need, and delete those you must erase.
3. Archive each linked workspace, following the steps for an attached user profile. This is irreversible and detaches the bucket.
4. Wait 3 hours if a bucket was attached.
5. Send the delete request.

Deletion removes the eligibility mark, so a customer keeping zero data retention needs a new, approved user profile first.